The clinical-trial-protocol skill in Anthropic's anthropics/healthcare GitHub repository drafts preliminary trial protocols, and its Step 3 intervention subskill (`references/03-protocol-intervention.md`) tells Claude how to specify drug dosing in Section 6.1. The dose is given in mg/kg or as a fixed mg amount. Weight-based doses need a calculation method, a body surface area cap such as "BSA capped at 2.0 m²", and rounding rules. Claude also states the route (IV, PO, SC, IM), the frequency (QD for once daily, BID for twice daily, Q3W for every 3 weeks), and the duration, including cycle length and number of cycles.